Research findings about a drug and its competitors need to be organized before a reader can use them. In Anthropic's anthropics/life-sciences repository, the asset-comps skill does this by producing a competitive map, which leads with the landscape's meaning for the drug under study (the subject asset) and a comparison against its main rivals, then continues as a fact-dense reference meant for reading start to finish. The step that builds the map is Phase 3, Synthesis, documented in `references/03-synthesis.md`, and it applies when `current_phase == "synthesis"`.